**Q: Chatty question, sorry! When I use Sanity through Claude, does the connector have anything for reference material, like docs, rules or help with migrating, or is it purely for changing content?**

It has reference tools too. Four of the 24 tools listed for the Sanity connector in the Claude marketplace deal with rules and guidance: `get_sanity_rules`, `list_sanity_rules`, `migration_guide` and `read_docs`. The two rules tools form a pair by name, one to list Sanity rules and one to get them. `migration_guide` is the one named for migration, and `read_docs` is the one named for documentation. The connector's other 20 tools cover documents, schemas, projects, datasets and configuration.